**I've been assuming the Grafana plugin for Claude only handles dashboards and alerts, and that anything about incidents or who's on call is out of its reach. Am I right?**

No, that assumption is mistaken. The Grafana MCP Server, listed in the Claude marketplace on claude.com, has incident and on-call tools as well. Its tool list includes `create_incident` and `add_activity_to_incident` on the incident side, and `get_current_oncall_users` on the on-call side. By their names, the first opens an incident, the second adds activity to one, and the third fetches the users who are currently on call. The plugin's short description mentions dashboards, datasources and alerting and then says "and more", so incidents and on-call show up in the tool names without being spelled out in that description.